On support duty, Marcus has two tickets from data analysts. One script was turned away at once, and another hung for half a minute before failing. Both run through a filtering proxy that sits behind a second, upstream proxy, and he needs to know where each failure came from.

The filtering proxy is `srt-proxy` from Anthropic Sandbox Runtime, started with `--parent-proxy`, which tunnels every allowed request through the upstream (parent) proxy. When the parent refuses a request, the client is told: the response quotes the parent's status line, both in its own status line and in its body. Marcus can look in either place for the first ticket.

The second ticket fits the rule for silent hosts. A request gets a 502 when its host takes over 30 seconds for the TLS handshake in an open tunnel.